**Cleaning blank blocks out of history**

*To keep payloads tidy, our serializer skips any content block that's empty. Harmless on Claude Opus 5.6?*

It can cause failures. When a thinking block is sent back, the API verifies that the system prompt, tools, and messages ahead of it haven't changed. Leaving an empty thinking block out of the history can fail that check, and Claude Opus 5.6 then returns a "bound to a different conversation" 400 error on the Messages API by default. Keep those empty blocks.

A change in an MCP server's tool list can trigger the same failure. So can your own migration work: any fix or prompt adjustment that alters the system prompt or tools should be applied in new conversations.